# Projects: asking Claude to test an iOS app

**Projects**, in the sidebar of Claude Desktop's **Code** tab, is where you open or create a project. To test an iOS app from one, say in the project's conversation what to test and tell Claude to use Remote Control, which lets it work on your Mac:

```text
Using Remote Control on my Mac, build the app and run it in the simulator to check the onboarding flow.
```

If Claude asks to work in the app's folder, allow it. Remote Control must already be set up on the Mac, with Claude Desktop v19.28495.0 or later. The iOS Simulator pane is in public beta on macOS.